**My teammate says only the newest Opus can run Managed Agents dreams. True?**

No, thirteen models across four families are supported. Dreams, the research-preview Claude Managed Agents jobs that reorganize a memory store using past session transcripts, run on the Claude API with these models:

- Fable: Claude Fable 5.2, Fable 5.1 and Fable 5
- Opus: Claude Opus 5.6, Opus 5.5, Opus 5, Opus 4.8 and Opus 4.7
- Sonnet: Claude Sonnet 5.6, Sonnet 5.5, Sonnet 5 and Sonnet 4.6
- Haiku: Claude Haiku 5.5

You choose one through the `model` parameter when creating the dream, using its ID, for example `claude-sonnet-4-6`, `claude-haiku-5-5` or `claude-fable-5-2`.